**Bright Data plugin: background skills**

The Bright Data plugin for Claude Code includes background skills that serve as best-practice references. They cover five Bright Data offerings: Web Unlocker, SERP API, Web Scraper API, Browser API and the Python SDK. The plugin's Claude marketplace listing states the purpose of these references as "ensuring your agent writes correct, efficient integration code".